**Incident review: an MCP server update and a wave of 400s on Claude Opus 5.5**

*What happened.* A coding agent built on the Claude API with Claude Opus 5.5 began failing partway through conversations. Nobody had deployed a change to the agent. The agent fetched its tool list from an MCP server on every request without pinning it, and the server had gained a tool.

*Why requests failed.* Claude Opus 5.5 has preserved thinking: the `signature` on each `thinking` block records the `system` prompt, the set of `tools` and all messages that came before the block. The larger tool set no longer matched that record. Where the API enforces this check, a mismatched block produces a 400 error unless the developer has opted into something else, and this agent had not.

An unpinned MCP tool list is one of several indirect edits. Different bytes behind an unchanged URL, or a proxy that alters the request, count as edits in the same way.

*Mitigation.* The on-call engineer opted into `drop_block`, which makes the API discard mismatched thinking and stop rejecting the request. The errors ended.

*Why the incident stayed open.*

- The mismatch was still there. Conversations now lost the affected reasoning silently where they had failed visibly before. The Claude Fable 5.2 migration guide's word for `drop_block` is a stopgap.
- The mitigation had a price. Dropped blocks aren't billed, but Claude Opus 5.5 re-creates reasoning it can no longer read, and that can raise output tokens.

*Follow-up.* The team pinned the tool list for the life of each conversation, so that what the agent has already sent stays unchanged on later requests.